`env` is an object field in a `.claude/launch.json` configuration entry. It gives a preview server in the Claude Desktop Code tab additional environment variables as key-value pairs. Don't put secrets in it, because the file is committed to your repository.

```json
{
  "name": "my-app",
  "runtimeExecutable": "npm",
  "runtimeArgs": ["run", "dev"],
  "env": { "NODE_ENV": "development" }
}
```